**Human Resources plugin for Claude Cowork**

The Human Resources plugin for Claude Cowork contains 9 skills. They cover recruiting, onboarding, performance reviews, comp analysis, and org health reporting. Among the recruiting skills are `/recruiting-pipeline`, which runs the hiring-manager intake and produces a role specification, and `/interview-prep`. The skills serve as a starting point that a team can customize with its own practices.